**Q: Half our traffic goes through Microsoft Foundry and half through Claude Models on Google Cloud (Google managed). Can one retirement calendar cover both?**

Keep two. Microsoft Foundry follows the Claude API lifecycle schedule, whereas Claude Models on Google Cloud (Google managed) sets its own lifecycle dates.

Setup differs as well. A Foundry request sends the deployment name, which defaults to the Claude API model ID, or to the alias where one exists. A default deployment of Claude Opus 5.6 is therefore named `claude-opus-5-6`. On the Google managed offering, you have a choice of global, multi-region and regional endpoints.